**Review notes: adding a newer model to two self-hosted Managed Agents deployments**

A pull request prepares two self-hosted Claude Managed Agents deployments for a model that is newer than their server release. The first deployment has `inference.provider` set to `foundry` (Microsoft Foundry). The second has it set to `gateway`, meaning a model gateway the team runs. The description reads: "No mapping changes. Our Foundry account uses the Claude API ID, and the gateway passes calls along. I added a model entry on both."

**Comment 1, Foundry mapping.** On `foundry`, and equally on `vertex` (Claude Models on Google Cloud, Google managed), a model newer than the release belongs in `model_id_overrides`. Please add it.

**Comment 2, matching IDs.** The account's use of the Claude API ID doesn't remove that step. Write the override so that the Claude API ID maps to itself.

**Comment 3, gateway mapping.** The second deployment needs the model in `model_map`. The `gateway` provider takes a `model_map` entry for each model it uses, so handle this one like the models already listed.

**Comment 4, effort.** Neither model entry sets `effort_default`. Set it in both, since an entry without it can leave the model on an earlier model's default effort level.

**Comment 5, system messages.** If agents on either deployment rely on `system.message` events, note that a newer model starts with them off under any provider. Look at `system_message_supported`, a model entry setting, before enabling them.